### `events.list(session_id=...)` as the polling alternative

`client.beta.sessions.events.list(session_id=session.id)` lets a Python client poll a Claude Managed Agents session instead of holding a stream open. The returned object exposes the events in `.data`, and each one has a `type` and an `id`. Using this SDK method is preferred over raw `requests` or `httpx` calls, whose read timeouts are per chunk and do not cap the total length of a call.

```python
events = client.beta.sessions.events.list(session_id=session.id)
for event in events.data:
    print(f"{event.type}: {event.id}")
```